**What `isLocalDevMcpEnabled` set to `false` still allows in Claude Desktop on 3P**

`isLocalDevMcpEnabled` set to `false`, with `isDesktopExtensionEnabled` unset, restricts MCP servers in Claude Desktop on third-party (3P) to these:

* Servers in `managedMcpServers`
* Servers of plugins in the organization plugins directory, including local servers but not `.mcpb` or `.dxt` files
* Remote servers that other installed plugins bundle
* In Code sessions, remote servers that users define in Claude Code's own configuration
* In Code sessions on 20.24353.0 or later, local servers of plugins that the organization requires or installs automatically from `allowedPluginMarketplaces`

Setting `isDesktopExtensionEnabled` to `false` as well stops the last group.